Writing a conversion script, a junior data engineer reaches the step where a derived number must be written out as JSON. She needs to know what shape the record takes and how to attach the unit.

The instrument-data-to-allotrope skill in the Bio-Research plugin (anthropics/knowledge-work-plugins) includes a field classification guide with an example calculated data document for the Allotrope Simple Model (ASM):

```json
{
  "calculated-data-name": "viability",
  "calculated-result": {"value": 95.2, "unit": "%"},
  "calculation-description": "viable cells / total cells * 100"
}
```

The example has three fields. `calculated-data-name` labels the quantity, here "viability". `calculated-result` is an object with a `value` and a `unit`, so the number and its unit stay together. `calculation-description` records how the value was derived. The guide uses this structure for values computed from other measurements in the same analysis.